A financial controller needs revenue figures for a quarterly review. He wants certified tables, a person to contact about them, and clarity about one billing field before he queries it. He is unsure how to word these questions for Claude.

The Informatica plugin's listing in the Claude marketplace gives two example prompts that fit. To find governed data, it suggests: "Find certified tables with customer revenue data and tell me who owns them". To check sensitivity before querying, it suggests: "Is the customer_email column in the billing schema classified as sensitive, and what policies apply to it?"

Both match what the plugin does, which is checking ownership, certification, sensitivity and applicable policy in the catalog of Informatica Intelligent Data Management Cloud (IDMC). An Informatica IDMC tenant and the Informatica Catalog Discovery connector are required.